Kwame heads IT at a hotel group and has pencilled in the new company login for Claude during the busiest booking week of the year. His help desk hasn't been briefed, and nobody has decided who handles requests from staff who need access.

Anthropic's recommendations for a smooth single sign-on (SSO) transition in a Claude or Claude Console organization address each gap:

- Schedule the SSO implementation during a time that minimizes disruption.
- Make sure the IT team is prepared to support employees with the transition.
- Have a clear process in place for granting access to authorized users.

For Kwame, that means moving the date to a quieter week, briefing the help desk beforehand, and settling how access is granted. The last point matters if he enables "Require SSO for Claude," since users outside the SSO application then can't reach their existing accounts.